Volunteers at a community radio station ask their assistant about studio bookings, playlists and, a few times a week, how to prepare a recorded interview for air. That last job has a step-by-step house routine, which the developer currently sends with every message to `claude-sonnet-5`.

Agent Skills has a place built for such a routine: Level 2, the main body of the Skill's `SKILL.md` file. Procedural knowledge goes there, meaning workflows, best practices and guidance. The body costs under 5k tokens, and it loads only when the Skill is triggered, which happens when a request matches the `description` in the file's YAML frontmatter. At that point Claude reads `SKILL.md` from the filesystem with bash, and only then does the routine enter the context window. A playlist question leaves it on disk. The developer's `description` must state both what the Skill does and when to use it.